# Developer extras in a plugin that non-developers also install

Oren maintains a Claude plugin for engineers and wants to add a language server and a helper executable. Product managers install the same plugin on claude.ai, and he worries about breaking it for them.

Claude Code supports components that claude.ai and Cowork skip: language servers, executables in `bin/`, per-user configuration prompts, output styles, and dependencies between plugins, among others. A plugin containing these still installs on claude.ai and in Cowork, so the language server is safe to add.

The executable is the exception. A top-level `bin/` directory stops claude.ai and Cowork from installing the plugin at all. Since the product managers need the plugin in the browser, Oren keeps a top-level `bin/` out of it.